Answering a documented FAQ is a great job to give AI, but a customer complaint or a judgment call should remain with a person. What separates these cases is whether AI should do the work, which is a different question from whether it can. In the 4D Framework (Delegation, Description, Discernment, Diligence), as presented in the Claude Academy course AI Fluency for Small Businesses, asking the "should" question is called Task Delegation.